Validate Plugin Marketplace Repository is a beta organization endpoint of the Claude API. It takes a plugin marketplace, a place where Plugins live, that is held in a public GitHub repository and checks whether it would synchronize into claude.ai. The check neither connects the marketplace nor stores it. The endpoint uses POST:

```
POST /v1/organizations/plugin_marketplaces/validate_repository
```